# Questions and Answers: Storing and Checking a Zoom Meeting SDK JWT

These answers reflect the Windows authentication guide in the Zoom plugin, a partner-built Claude plugin in Anthropic's knowledge-work-plugins repository. A JWT (JSON Web Token) is what a Windows Meeting SDK app uses to authenticate.

**What does a valid token look like?**
Its length is 200-500 characters, its first three characters are `eyJ`, and two periods (`.`) divide it into three parts.

**Where does the example app keep it?**
In `config.json`, under the key `sdk_jwt`. The sample file has two other keys, `meeting_number` and `passcode`, and all three hold placeholder values.

**How is the file read?**
The example function `LoadJWTFromConfig` includes `json/json.h` and parses the file into a `Json::Value` named `config`. It prints an error and returns `false` in three situations: the file is not found, parsing fails, or `sdk_jwt` is absent. Otherwise it copies the token into a wide string:

```cpp
std::string jwt_str = config["sdk_jwt"].asString();
jwt_token = std::wstring(jwt_str.begin(), jwt_str.end());
```

**The token loaded, so why did authentication return `AUTHRET_JWTTOKENWRONG` (code 3)?**
A malformed token is one of four causes that the guide lists. The token may also have expired, which typically happens after 24-48 hours. It may have been generated with the wrong SDK Key/Secret, or for a different app.

**What fixes code 3?**
Three steps are suggested: generate a fresh JWT from the Zoom Marketplace, verify that the SDK credentials match, and confirm the format by looking for the "eyJ" prefix and the two dots.